**Q: `usageAnalytics.list` is a `list` permission, and viewers get all the list permissions. So why is our Claude Viewer account missing it?**

The viewer role's `get` and `list` permissions are the ones on workspace resources. `usageAnalytics.list` is checked on your Anthropic organization instead, and in Claude Models on Google Cloud (Anthropic managed) the predefined IAM role that carries organization-level permissions is `roles/claude.admin` (Claude Admin). That role is everything in `roles/claude.user` plus the permissions checked on the organization, with `externalKeys.*` and `usageAnalytics.list` as examples. Moving the account up to `roles/claude.user` wouldn't help, as that role also stops at workspace resources. Keep in mind that `roles/claude.admin` also lets the account send messages and delete files.